**Steps to trust a private CA on Docker Compose? Self-hosted Claude Managed Agents, needed for an internal MCP host.**

Check `.env` first. If it sets `SSL_CERT_FILE`, add the certificate authority's certificate to the file named there. Otherwise, mount it:

1. Place `ca.pem` beside `docker-compose.yml` and run `chmod go+r ca.pem`.
2. Uncomment the mount to `/etc/cma-server/ca.pem` in `docker-compose.yml`. If the `cma-server` service has its own `volumes:` list, add the mount there as well.
3. Set `SSL_CERT_FILE=/etc/cma-server/ca.pem` in `.env`.
4. Recreate the container:

```bash
docker compose up -d --force-recreate cma-server
```

Run that command in a terminal where no `ANTHROPIC_`, `CMA_`, `SSL_CERT_`, or proxy variables are set, with the same `COMPOSE_FILE` value or `-f` options that started the stack. Allow the Model Context Protocol (MCP) host afterward.